Anthropic's guide "Zero Trust for AI agents" makes a recommendation about updates at the infrastructure layer: enable automatic updates on any component where the risk of an automated update causing an outage is acceptable. The advice is conditional, so it covers only components that pass that test of outage risk. The guide's reasoning is that manual approval steps add delay, and it states that "delay is now the primary risk."